`0D7581D2C51C59DF686C3000C70BF543F9F6C6CB` and `60C2D9C51F09822FFF4F194DE9EEDB67451292D1` are the SHA-1 thumbprints of two Windows signing certificates from Anthropic, PBC. The first identifies the certificate used through version 0.1.60 of the Claude Science desktop app. The second applies from version 0.1.61 and is valid until October 28, 2027. If security software allows the app by thumbprint, neither entry should be removed before all PCs have reached 0.1.61 or later. The standalone app has closed: its access period ended December 16, 2026, or January 8, 2027 for Enterprise.